The social-content-engine skill in Anthropic's Small Business plugin sets a default horizon for its content calendar, the horizon being how far ahead the calendar is planned. That default is 30 days. The skill extends it to 60 or 90 days only when the owner has a dated reason, and it names three examples of such a reason: a seasonal push, a launch, or a trade show.